**Q: My endpoint might be down for an hour. Will the MCP server keep retrying events until it comes back?**

Don't count on it. SEP-3415, the MCP Events Extension (created 2026-10-05, Final), bounds webhook retries: servers SHOULD cap both the number of attempts and the elapsed retry window, and SHOULD NOT retry indefinitely. Its example is 3 to 5 attempts spread over no more than 10 to 15 minutes. If the server has suspended delivery after repeated failures, that suspended time pauses the window rather than consuming it.

An event whose retries run out is treated as abandoned when the server computes the cursor watermark, the position marking everything acknowledged or given up on. Where the upstream system is durable, the event can be recovered by cursor replay. Replay is optional per event type.